**Q: Where in the conversation does the "this is your final call" warning go in a Claude API agent loop?**

Place this last-call message, sent on the turn before your code's cap on calls, the same way you would place a clock showing elapsed time. There are two forms. One is a new message; for the clock, the preferred kind is a mid-conversation system message where the model accepts one. The other is the in-message form, where the warning goes at the end of each of that turn's tool results.

Either form adds text at the newest point instead of rewriting earlier content, so the cached prompt prefix still matches. Check your target model beforehand: some models read harness text inside or straight after a tool result as a possible prompt injection.